Claude Code Review and PR Steward each have their own monthly spend limit per repository, and they handle those limits differently. Code Review skips paid reviews once too little is left for one. PR Steward pauses or stops, and it can spend past the limit before it does. An Owner sets either limit or both in US dollars at list price, before discounts.